Tool runner streaming is switched on in three different ways across the Claude SDKs. The tool runner is the beta helper that automates Claude's tool-use loop. Python and TypeScript take a request parameter, `stream=True` and `stream: true` respectively. C#, Java and Ruby use a method on the runner: `Streaming()`, `streaming()` and `each_streaming`, in that order. Go has a dedicated constructor, `NewToolRunnerStreaming`, whose runner you iterate with `AllStreaming(ctx)`.